`MCP_TIMEOUT` is an environment variable that Claude Code 0.2.41 introduced for configuring the MCP server startup timeout. The same release changed how startup worked: MCP server startup no longer blocked the app from starting up. Claude Code is Anthropic's agentic coding tool that runs in the terminal, and both changes in 0.2.41 concerned the startup of MCP servers.